Imani, a cloud engineer for a museum's ticketing system, has an AWS access key, secret key and session token in her shell. She wants to inspect a vault credential on Claude Platform on AWS and is unsure how to authenticate a plain curl request.

The example for the beta Retrieve a Credential endpoint signs the request with SigV4:

```bash
curl https://aws-external-anthropic.$AWS_REGION.api.aws/v1/vaults/$VAULT_ID/credentials/$CREDENTIAL_ID \
    -H 'anthropic-version: 2026-10-21' \
    -H 'anthropic-beta: managed-agents-2026-04-01' \
    --aws-sigv4 "aws:amz:$AWS_REGION:aws-external-anthropic" \
    --user "$AWS_ACCESS_KEY_ID:$AWS_SECRET_ACCESS_KEY" \
    -H "x-amz-security-token: $AWS_SESSION_TOKEN" \
    -H "anthropic-workspace-id: $ANTHROPIC_AWS_WORKSPACE_ID"
```

The `--aws-sigv4` option names the region and `aws-external-anthropic`. The `--user` option joins the access key ID and secret access key with a colon. The session token goes in the `x-amz-security-token` header, and the workspace ID goes in `anthropic-workspace-id`. Imani gets back the credential's record without its sensitive fields.